**What sits between "fingerprint matches" and "run the tool call test" when an MCP tunnel in Claude Enterprise moves to a CA that setup added?**

There is a wait, and what you wait for depends on the deployment tool:

- **Helm:** no old pod may be left.
- **Docker Compose:** each added host must have the new server certificate.

So an Owner's confirmation that the install's fingerprint matches the added certificate authority (CA) doesn't clear you to test. Meet the condition for your tool, then test the tunnel with a tool call. Argo CD and `kubectl apply` installs follow the Helm instructions where they have none of their own. Research preview tunnels need release 3.0.0 or later.